**Telling a redeploy from a publish result**

After an agent built with the TypeScript Agent SDK publishes a page, the application may want to know whether an existing artifact was redeployed. The optional boolean `updated` answers this, since it is set to true in that case. The page's location arrives in `url`, and the local file path it came from arrives in `path`. Publish-time advisories, if there are any, come as strings in the optional `warnings` array. All four fields belong to the publish branch of `ArtifactOutput`, the result type of the `Artifact` tool.